**Troubleshooting: failed bash and text editor calls**

These entries cover handlers for the Claude API's client-executed bash tool (`bash_20250124`) and text editor tool (`text_editor_20250728`), where your code performs each action that Claude requests in a `tool_use` block.

**The bash handler crashes because `command` is missing.** The input has two possible shapes, `{"command": "<string>"}` and `{"restart": true}`, and the second has no command. Look for `restart` first, reset the session, and reply with a confirmation string. Only otherwise should the handler run `command`.

**Claude never sees a program's error messages.** Check whether the handler returns stdout alone. The bash result should contain stdout and stderr together.

**An edit changed several places in a file.** `str_replace` takes `path`, `old_str` and `new_str` and is meant to alter exactly one occurrence. A handler that replaces all matches is wrong. More than one match must produce an error, and so must zero matches.

**A file's earlier contents are gone after `create`.** That command overwrites `path` with `file_text`. The handler is expected to make a backup when the file already exists.

**Inserted text landed one line off.** `insert` places `insert_text` after line `insert_line`, and 0 means the start of the file.

**How should a failure be reported?** Both tools use the same shape. Send a `tool_result` that carries the error text and sets `is_error` to `true`, which lets Claude recover:

```json
{
  "type": "tool_result",
  "tool_use_id": "...",
  "content": "old_str matched 3 times; expected exactly 1",
  "is_error": true
}
```